**Beginner here. A senior engineer looked at my Claude API cost notes and asked if our model and effort were "ever swept." What does she mean?**

She is asking whether anyone tried different models and different `effort` levels against an eval, meaning a set of tests that scores the application's output quality, or whether the current values were picked once and left alone.

A cost profile built from code records two settings, the Claude model in use and its `effort` level, and then asks that question about each. Model choice and effort are tradeoff levers, which exchange cost for intelligence, so the answer shows whether the present balance was ever measured. If the code leaves `effort` unset, look up that model's default in current documentation or the live Models API.